**I count five workspaces in our Claude Platform org including the default, but List Workspaces gives me four. How do I get the missing one, and can I fetch it directly afterward?**

List Workspaces leaves out the default workspace unless you ask for it with this parameter:

```
include_default=true
```

The default workspace has an ordinary `wrkspc_` ID, and API responses carry that ID in the `anthropic-workspace-id` response header. Once you have it, Get Workspace accepts the ID for a direct lookup. Update Workspace accepts it as well, with one restriction: it rejects a new name for the default workspace.